**Q: What does `compliance_configuration_restricted` mean in the Claude Tag API?**

It means that the organization's compliance configuration does not let Claude Tag store anything new. The beta Claude Tag API sends this error code with HTTP status 403.

Several other Claude Tag errors also use 403, including `api_key_scope_missing` and `claude_tag_writes_not_enabled`, so the status alone doesn't identify the cause. The `error_code` does, and this one points to the organization's compliance configuration rather than to the API key. Its details object is `BetaComplianceConfigurationRestrictedErrorDetails`, which has a single field:

```json
{"error_code": "compliance_configuration_restricted"}
```